**Q: If I open Claude in a Google Doc, can it see my inbox and the rest of my Drive?**

Mostly no, with one notable exception. When you send a message, Claude for Google Workspace (beta) reads the relevant parts of the open file plus your selection. Apart from content from connectors you turn on, it cannot see your email, calendar, or other Drive files. To use outside content, paste it into the chat or attach a file.

The exception is spreadsheets. If you or your admin grants the Sheets permission for native Google charts, Claude can read, change, and delete any spreadsheet you can open. That access applies from all three apps: Google Docs, Sheets, and Slides.